# One request, annotated: two MCP servers and a chart

The Python call below uses the MCP connector (beta), through which the Messages API talks to remote Model Context Protocol (MCP) servers. The numbered comments match the notes that follow.

```python
import anthropic

client = anthropic.Anthropic()

response = client.beta.messages.create(
    model="claude-opus-5-6",
    max_tokens=4096,
    betas=["mcp-client-2026-11-21"],  # (1)
    mcp_servers=[  # (2)
        {
            "type": "url",
            "url": "https://mcp.example1.com/sse",
            "name": "mcp-server-1",
            "authorization_token": "TOKEN1",  # (3)
        },
        {
            "type": "url",
            "url": "https://mcp.example2.com/sse",
            "name": "mcp-server-2",
            "authorization_token": "TOKEN2",
        },
    ],
    tools=[  # (4)
        {"type": "mcp_toolset", "mcp_server_name": "mcp-server-1"},
        {
            "type": "mcp_toolset",
            "mcp_server_name": "mcp-server-2",
            "default_config": {"defer_loading": True},  # (5)
        },
    ],
    messages=[{"role": "user", "content": "Chart our revenue by quarter."}],
)
```

**(1) The header.** This value turns on images from MCP tools, such as charts and screenshots, which is a beta capability. It must be the only MCP beta header, because pairing it with another `mcp-client` header returns a 400 error. An image reaches Claude before your code can look at it, and text inside the image can be an attempt to steer Claude. Both servers should therefore be ones you trust.

**(2) The servers.** Two definitions attach two servers to a single request. Each has its own `url` and `name`.

**(3) The credential.** A server that requires OAuth gets its access token through `authorization_token`. The field lives inside each definition, so `TOKEN1` belongs to the first server and `TOKEN2` to the second.

**(4) The toolsets.** Every server has a corresponding `mcp_toolset` entry, tied to it by `mcp_server_name`, which repeats the server's `name`.

**(5) A setting for one server.** `default_config` sits on the second toolset, so deferred loading applies to the tools of `mcp-server-2`. The first toolset has no configuration and stays plain.